**`opt_fields` and `opt_pretty` in the Asana REST API**

`opt_fields` is the Asana API option that expands a response beyond its compact form of `gid`, `name` and `resource_type`. It is a comma-separated list with dot-notation for relations and an `(a|b)` group operator:

```
assignee.name
memberships.section.name
```

On GET it is appended to the query string; on POST or PUT it is nested under an `options` object beside `data`. The related `opt_pretty=true` indents the JSON, and the asana-api skill in Anthropic's claude-tag-plugins repository marks it as for development only.